**SEP-2243: why mismatches are rejected**

SEP-2243 (created 2026-02-04), the Model Context Protocol (MCP) proposal that mirrors JSON-RPC fields into HTTP headers on Streamable HTTP, explains why header and body values that disagree cause rejection. The rule prevents potential security vulnerabilities and error conditions that could arise when network components rely on different sources of truth. As an illustration, a load balancer or gateway might route using the header values while the MCP server executes using the body values.